**A server that demands OAuth still demands it through a tunnel**

Putting a Model Context Protocol (MCP) server behind an MCP tunnel on Claude Platform (research preview) does not satisfy that server's own authentication requirement. Whether Claude Managed Agents or the Messages API sends the traffic, the tunnel's contribution is an encrypted route, with no authentication to the server at the far end. Provide the OAuth or bearer token credential separately, in the manner you use for untunneled MCP servers. In Messages API calls, the place for it is the MCP connector's `authorization_token` option within `mcp_servers`.